A Plugin called `review-tools` has a valid name in the Claude Plugins API, while `Review_Tools` is rejected for its uppercase letters and underscore. Spaces and other punctuation fail as well. Only digits, hyphens and lowercase letters (any alphabet counts) are allowed, with a ceiling of 64 characters. The place to correct such a name is the manifest `.claude-plugin/plugin.json`, since Create Plugin, the Claude Enterprise endpoint `POST /v1/organizations/plugins`, draws `name` from there along with `display_name`, `description` and `manifest_version`.